Managed Agents outcomes, the feature that has a Claude Managed Agents session iterate until a grader finds that its work satisfies a rubric, are offered on three platforms. These are the Claude API, Claude Platform on AWS, and Claude Models on Google Cloud (Anthropic managed). The status is beta on each of the three, and on each the feature is reached through the Managed Agents API with all of that API's models supported.